**Sharing a Claude Code channel you built**

When other people should be able to install your Claude Code channel, the MCP server that bridges an external system and a session, there are two steps: wrap it in a plugin, then publish that plugin to a marketplace. One limit remains afterward. A channel hosted in a marketplace of your own isn't on the approved allowlist, which means that running it requires the flag `--dangerously-load-development-channels`. The channels feature is a research preview that Team and Enterprise organizations need to turn on before use.